The `managed-agents-2026-04-01` beta header covers outcomes in Claude Managed Agents, the feature that has an agent iterate on an artifact until it meets a rubric. You do not attach it by hand when using the SDK, which adds it to every `client.beta.sessions.*` call automatically. Outcomes have no extra header of their own, so session code that defines one needs nothing further in its header configuration.